The `oncall-setup` skill in Anthropic's oncall-kit allows Phases 0–3 of its five-phase setup to run on either of two surfaces: the Slack channel, or a local Claude Code session in the repo. Phase 4 (Install) requires the channel. For that phase, `@Claude` must be invited to the on-call channel and to each alert channel to watch, and a Claude org Owner must add the repo to the channel's access bundle. The kit's `TAG-SETUP.md` separates what users can do themselves from what needs the Owner, and it contains a paste-ready request message.